At a translation bureau, every new mail rule means editing one large script that nobody likes to touch, and when a message is misfiled there is no record of what ran. Lucía, the engineering lead, is looking for a better structure.

The listener pattern in the email-agent demo (anthropics/claude-agent-sdk-demos, Claude Agent SDK) addresses both complaints. Listeners are TypeScript files that respond to email events, and the demo states these benefits:

- **Flexible:** behavior can change without modifying the core system.
- **Powerful:** listeners have full access to email operations plus AI reasoning, the latter from Claude subagents through `context.callAgent()`.
- **Type-safe:** schema validation ensures correct AI outputs.
- **Auditable:** all executions are logged with timing and results.

Lucía could put each rule in its own listener and consult the execution log about a misfiled message. The demo's finance example marks its `callAgent()` option "when callAgent is implemented".